**Timeline: behavior that shifted on the way to Claude Code 2.1.323**

**2.1.318.** The environment variable `CLAUDE_CODE_DISABLE_AGENT_PROGRESS_SUMMARIES` became available in Claude Code. Given the value `1`, it turns off subagent progress summaries along with the requests that write them.

**2.1.321 and 2.1.322.** In these versions, a self-hosted on-demand runner whose work order was superseded exited with code 0, a change from the earlier code of 1.

**2.1.323.** Several things happened in this release:

- The superseded runner's exit code was reverted to 1.
- The changelog listed the progress-summary variable, noting that it had been available since 2.1.318.
- The cap on messages that each of a user's sessions on one machine can send the others without a prompt from the user went from about 20 to 100,000.
- The matching cap for a Claude Desktop Code tab session, which counts messages to the user's other sessions before it waits for the user to type again, went from 20 to 100,000.
- Organization settings and policy requests stopped using a proxy set only by `ALL_PROXY`. Networks that need a proxy for them require `HTTPS_PROXY`.
- `/security-review` began asking before Claude runs it.
- Skills' inline git commands began stopping in bare-repository worktrees and similar folders until the user allows them, outside auto mode and bypass mode.

The changes in 2.1.323 ran in both directions. Messaging between sessions needs the user's input far less often, while `/security-review` and skills' inline git commands gained points at which Claude Code waits for permission.